Triple Whale is a small ecommerce company based in North America and the subject of an Anthropic case study about the Claude Platform. The company uses Claude to power AI agents that serve brands of all sizes. Those agents automate complex analyses and surface insights in four areas of a brand's business: customer acquisition, retention, conversion strategies and operations.